**Challenging a review finding that contradicts your code in Claude Code**

Imagine that Claude Code's `/code-review` says `isValidEmail` doesn't trim spaces, yet you can see `trim()` called on line 4. A reviewer that reads changes cold can miss details, so the finding may not hold. Repeat the claim to Claude, point to the line that conflicts with it, and request another check along with a verdict on whether the finding stands. Among the three ways of handling findings (fix now, ask why, leave it), this one is "ask why".